**Minimum SDK versions for compacting on my own schedule**

*Our Python agent pins an `anthropic` release older than 1.7.0, and a sibling service is in TypeScript. We want to compact once each task phase ends. What do we need?*

Upgrade the Python package first. On the Claude SDK tool runner (beta), on-demand compaction is `compact_before_next_turn()`, available in `anthropic` 1.7.0 and later. The TypeScript counterpart, `compactBeforeNextTurn()`, requires `@anthropic-ai/sdk` 0.127.0 or later.

Both methods need the beta `compact-2026-09-04`. Don't substitute `compact-2026-01-12`, which belongs to server-side compaction. Before rolling out, confirm that your model and platform are supported: they are named under Availability at `https://platform.claude.com/docs/en/build-with-claude/compaction-on-demand`.